Samuel, the founder of a three-person software consultancy, handles all of its sales himself. He writes proposals and thinks through deals in Claude, then moves to another window to check or update a client's details in Attio, his CRM (customer relationship management system). The back and forth breaks his concentration many times a day.

The Attio integration in the Claude marketplace is aimed at this situation. Its listing states the goal this way: "Make Attio a seamless part of your AI workflow, so you can manage relationships and close deals faster without switching tools." That is the listing's own claim about the integration's purpose.

The way it pursues the goal is by giving access to the entire Attio CRM directly from Claude. Samuel selects "Add to Claude" on the listing and can then search, manage and update Attio from Claude.